**Q: I was planning to paste our whole 40-page brand book into the design system's README, or else move all the rules into skills and just link them. Which is better for Claude Desktop on 3P?**

Neither works well. In a design system for Claude Desktop on third-party (3P), `README.md` describes your brand in words: its voice, its look, and the rules that always apply. Claude reads the entire file every time, so keep it short.

The README is also how Claude locates your other files, so name each by its path, such as `fonts/AcmeSans-Regular.woff2`.

You can list skills there for Claude to follow, but Claude may not always use them. Write your most important rules directly in `README.md`.